`timeout` and `stream_idle_timeout` both affect streams in the Anthropic Ruby SDK, but they measure different things. `stream_idle_timeout` counts time without data: once a Claude API stream has started, it fails after 5 minutes of receiving nothing, unless you change that default. `timeout` counts running time. When you set it on the client or in `request_options`, any stream that runs longer than that many seconds is ended.

```ruby
anthropic = Anthropic::Client.new(
  stream_idle_timeout: 60, # fail after 60 seconds with no data
  timeout: 600             # end any stream that runs past 600 seconds
)
```